**Q: Is there any result from the ip-legal plugin's trademark triage that lets us skip hiring trademark counsel? And how much review does a small project need?**

There is no such result. Whatever the triage finds, the `/ip-legal:clearance` skill in Anthropic's claude-for-legal GitHub repository always recommends a full clearance opinion from registered trademark counsel. What varies is the scale: the opinion should be scaled to the investment the mark will carry. The skill illustrates this with a contrast: "A mark you'll put on a product line and a Super Bowl ad carries more weight than a mark for a one-off pop-up." A small, short-lived use therefore carries less weight than a major launch, but the recommendation to get counsel's opinion applies to both.